Long-running agent jobs reconcile supplier invoices for a restaurant group, launched from several services that hold different credentials. The jobs table has a "project" column that each service fills from its own config, and some entries are plainly wrong.

These jobs are Claude Managed Agents sessions, and the platform reports where each one lives. The response that creates a session includes the `anthropic-workspace-id` header, the `wrkspc_`-prefixed ID of the workspace that the API key or access token resolved to. Storing that value at creation records which workspace the session belongs to.

The header isn't limited to the Messages API. The same accessors read it from other Claude API endpoints, including the Claude Managed Agents APIs. In the Python SDK, that means a `with_raw_response` call followed by `response.headers.get("anthropic-workspace-id")`. Expect no header if the request fails before authentication completes, such as with a 401 error.